`RestartSec` is the wait systemd applies before restarting a unit. For a Claude Code self-hosted runner run as a systemd unit with `Restart=always`, systemd by default waits the same `RestartSec` before every restart, whether the runner had a failed start or a normal exit. Choose a value that suits both cases, and alert on the unit's restart count. Runners execute Claude Code cloud sessions inside your network in self-hosted environments, which are in public beta on Team and Enterprise plans.